Yusuf is building a settings screen that shows which enterprise options Anthropic has cleared for each business customer. His draft has three fixed rows and prints "off" whenever the response lacks an entry.

The data comes from `programs.efs.features` on a retrieved Claude API user profile, the record of one customer. This map lists Enterprise Frontier Safeguards features by key:

- `data_retention_exemption`: use of models that normally require data retention, without the data being retained.
- `cmek`: customer-managed encryption keys.
- `storage`: customer-owned storage.

Every feature that the caller's organization may read has a key, whether or not it is approved. A missing key does not mean the feature is inactive, so his screen should not print "off" for it. Anthropic may add features, so unrecognized keys are ignored. A profile list shows `efs` as `null`, and beta headers `user-profiles-2026-09-04` and earlier omit `programs`.